# Decision guide: Anthropic didn't approve your Linked billing app

A Linked billing app (Claude Platform OAuth, beta) shows **Not approved** in the Claude Console when Anthropic reviewed the app, or a change to the live app, and didn't approve it. Here is what each possible response does.

**Publish again?** That isn't available. You can't republish the app yourself.

**Edit the app?** You can change it, but the edit starts no new review.

**Contact Anthropic support?** This is how to request another review.

**Wait it out?** The restrictions don't lift without approval. A rejected change to a live app stays in effect, and new connections remain limited to the people on your **Test users** list. The testing rules for spend caps, the customer's monthly limit on what you can bill, continue as well. A person who links must set $50 USD or less, the amount field starts at $50 USD, and **Continue without a limit** isn't offered. Nobody can remove the cap in the Console or set it above $50 USD. Once Anthropic approves the change, these cap rules stop, the list is hidden, and any eligible customer can link.

**Delete and start over?** Weigh the cost first. Deletion is irreversible and unlinks all customers. It revokes every OAuth token, disables the client ID, and causes requests that bill a customer to be refused. You would have to warn customers beforehand, since Anthropic doesn't email them. The new app would begin in testing under a new client ID, every customer would need to link it, and none of their spend caps would transfer.